**Q: My send call in the Zoom Windows Meeting SDK sometimes fails. How do I tell why a chat message didn't go out?**

Check the `SDKError` value that `SendChatMsgTo(msgInfo)` returns. The Windows chat example in the partner-built Zoom plugin (Anthropic's knowledge-work-plugins repository) switches on it, with `g_chatController` as the chat controller:

```cpp
SDKError err = g_chatController->SendChatMsgTo(msgInfo);
switch (err) {
    case SDKERR_SUCCESS:
        std::cout << "Message sent" << std::endl;
        break;
    case SDKERR_INVALID_PARAMETER:
        std::cerr << "Invalid message parameters" << std::endl;
        break;
    case SDKERR_NO_PERMISSION:
        std::cerr << "No permission to send chat" << std::endl;
        break;
    case SDKERR_WRONG_USAGE:
        std::cerr << "Chat not available (not in meeting?)" << std::endl;
        break;
    default:
        std::cerr << "Failed to send: " << err << std::endl;
}
```

`SDKERR_SUCCESS` means the message was sent. `SDKERR_INVALID_PARAMETER` points to invalid message parameters, and `SDKERR_NO_PERMISSION` means there is no permission to send chat. `SDKERR_WRONG_USAGE` means chat is not available, possibly because the app is not in a meeting. The default case prints any other error code.